Some customers of a platform built on Claude need their safety data to stay in a cloud account that they hold. Others need the ability to revoke their key. Both needs point the platform to the same choice in Enterprise Frontier Safeguards (EFS): use the customer's own bucket and key, with the bucket in Amazon S3 or Google Cloud Storage.